An astronomy club's developer wants an assistant that crunches telescope logs with shell commands and small programs. She has started sketching her own loop of model calls plus a throwaway machine to run whatever the model asks for.

Claude Managed Agents already divides the work along those lines. The agent loop, meaning Claude plus its tool calls, runs on Anthropic's orchestration layer. The tools themselves (bash, file operations, code) execute in a container, an isolated compute instance that serves as the tool-execution workspace. The loop does not run inside the container; it acts on the container through tool calls.

To use it, she creates an agent with `POST /v1/agents`, defines the container's configuration as an environment at `/v1/environments`, and starts a session at `/v1/sessions` that references both. A command that parses a log file then runs in the container, at the request of a loop running on Anthropic's side.